**How to run a Railway project by prompt with the Railway plugin in Claude Code**

The Railway plugin on the Claude plugin marketplace brings Railway agent skills and a hosted MCP (Model Context Protocol) server to Claude Code, so you can deploy, configure, monitor and troubleshoot Railway apps and infrastructure from there. You operate it by asking Claude in natural language. The steps below use example prompts from the plugin's listing.

**1. Provision data services.** Ask "Create a new Postgres database for my project". Postgres is one of four supported database types, alongside Redis, MySQL and MongoDB.

**2. Add object storage if the app needs it.** The plugin supports S3-compatible storage buckets, and the listing's prompt names a location: "Create an S3 bucket in the Amsterdam region".

**3. Ship the code.** Say "Deploy my app to Railway". Custom domains, private networking and multi-region deployments are also supported.

**4. Investigate a failure.** When a release goes wrong, ask "Check why my deployment is failing".

**5. Watch resource use.** "Show CPU and memory metrics for my service" is the listing's example for this.

**What you will and won't be asked to approve.** The plugin includes a built-in hook that auto-approves Railway CLI (command-line interface) and API commands, so you don't need to confirm each one manually while these steps run. The exception is destructive actions, which still require your explicit confirmation.